**Q: I remember Claude Opus 4.6 throwing in extras even at `medium`. Claude Opus 4.7 fixes the one function I name and stops. Did I break my prompt?**

Probably not. The two models treat the effort parameter differently. Effort, set with `output_config.effort`, tells Claude how many tokens to spend on a response, and Claude Opus 4.7 follows the chosen level more strictly than Claude Opus 4.6 does. The difference shows most at `low` and `medium`.

At lower levels, Claude Opus 4.7 limits its work to what you asked for instead of going past the request, so fixing only the named function is in character. If you want the neighboring functions handled too, include them in the request. If what you're seeing is shallow reasoning on a complex problem, raise the effort level.